**Q: My script validates `scope` against user, project, and local, and it just choked on `claude plugin list --json`. One plugin also had version `unknown`. Which values should I expect?**

The `scope` values that Claude Code reports depend on the kind of plugin:

* Installs use `user`, `project`, `local`, or `managed`.
* Skills-directory plugins use `user` or `project`.
* Session-only plugins use `session`.
* Plugins synced from claude.ai use `synced`.
* Built-in plugins use `user` or `managed`.

Your check therefore needs `managed`, `session`, and `synced` too.

As for `version`, a marketplace install reports the version that Claude Code computed at install time. Any other plugin reports the `version` in its manifest, and the string `unknown` means that the manifest doesn't declare one.